**A Claude Code subagent's working directory**

A Claude Code subagent starts in the main conversation's current directory, provided that directory is inside the session's working directories. Inside the subagent, a `cd` command doesn't persist from one Bash or PowerShell tool call to the next. It also leaves the main conversation's working directory unchanged, so a subagent moving around the file tree won't shift where the main conversation is working.